"An add-in with this ID already exists" is a message that Microsoft 365 Admin Center can report when an admin uploads a Claude Office add-in manifest generated by the claude-for-msft-365-install plugin, even after the file has passed validation. The cause is that the manifest template carries the marketplace install's ID. The fix is to edit `manifest.xml` directly, replace the text inside the `<Id>` element with a fresh UUID, and then re-validate the file.